**Q: Claude suddenly sent back two tool requests in one reply, and I never asked for that. Bug?**

That is the expected behavior. The feature is called parallel tool use, and it is the default in the Claude API: on a supported model such as `claude-opus-5-6`, Claude may call more than one tool in a single response. Note the word "may". A response can still contain a single call, so your code should cope with one or with several.

Parallel tool use can be disabled when you need that. If you leave it on, answer every request: each `tool_use` block in the response needs a matching `tool_result` block, and all of them go in the next user message.